The first request from a food-truck menu translator comes back as a 401 error. Its Java code builds a client with only a base URL, and the developer wonders what is missing.

The Claude API answers with 401 when the client has no credential. The Anthropic Java SDK offers three ways to supply one. A Developer API key goes to `apiKey()`:

```java
AnthropicClient client = AnthropicOkHttpClient.builder()
    .apiKey("my-anthropic-api-key")
    .build();
```

An access token, such as one that federation issues, goes to `authToken()` instead. The third way needs neither option, because `fromEnv()` can find a credential from a CLI sign-in or from Workload Identity Federation:

```java
AnthropicClient client = AnthropicOkHttpClient.fromEnv();
```

For the translator, the developer either adds the key to the builder or, having signed in through the CLI, switches to `fromEnv()`.